The τ-bench setup guide in anthropics/cwc-workshops warns that shell state does not persist between separate Bash tool calls in most harnesses. A `cd` into the repository sticks, since the working directory is preserved, but virtualenv activation does not carry over:

```bash
source .venv/bin/activate
```

Running `pip install` or `tau2` without re-activating hits the system Python and fails confusingly. The guide offers two fixes: chain every command with `&&` after the activation, or call the venv binaries (`.venv/bin/pip`, `.venv/bin/tau2`) by absolute path.